**Q: Can the fallback credit end up covering more tokens than my refused request had cached? The prompt counts bigger on the model I retry with.**

It can't. Fallback credit is the Claude Platform beta (header `fallback-credit-2026-07-01`) that bills cached tokens at the read price when you retry a refused request on a fallback model. Its amount is measured on the prompt as the fallback model counts it, but it has a ceiling: it never exceeds what the refused request read from its cache. A larger count on the fallback model doesn't raise that ceiling. The amount can also be zero even though the credit token was redeemed. One such case is when the fallback model's cache already holds the prompt.